**Strict mode plus `defer_loading`: model scope**

Strict mode for tools uses a grammar that the Claude API compiles. On Claude 5.5 and earlier models, that grammar builds from the full list of tools. Adding `defer_loading`, which keeps a tool out of context until tool search finds it, consequently does not make the API recompile the grammar. The statement is limited to Claude 5.5 and earlier; tool search itself starts at Claude 4.5.